Jeff Rubin's redesigned practice assessment at Syracuse University works much like a flash card. A student receives a term and types an answer. Claude grades the response and identifies where it could be stronger, drawing on actual words Rubin has used in class. Anthropic's case study reports that exam scores jumped 12 points, giving the highest first-exam results in Rubin's 15+ years of teaching the course. "It wasn't the tool," Rubin said. "It was how I was using it."